**Porting guide: adding dynamic workflows to an idle-driven session loop**

Many clients for Claude Managed Agents (beta) follow one rhythm: send a message, read until `session.status_idle`, then respond. Once the agent can start dynamic workflow runs, which divide a large job among many threads, that rhythm needs three changes.

**1. Move tool handling out of the idle branch.** A run's threads call your client for custom tools, tool confirmations and, on a self-hosted sandbox, sandbox tools. As long as other threads in the run are working, the session remains `running` and no `session.status_idle` is sent, so a handler gated on a `requires_action` idle leaves the call unanswered. Trigger on `agent.tool_use`, `agent.mcp_tool_use` or `agent.custom_tool_use` the moment it arrives.

**2. Keep reading one stream.** These calls show up on the primary thread, which is the session-level event stream. The event's `session_thread_id` tells you which run thread asked, but the reply takes only the `tool_use_id` or `custom_tool_use_id`.

**3. Reinterpret `running` and `idle`.**
- A running run pins the session at `running`, even at moments when none of its threads works. The single idle possible then is `requires_action`, sent when no thread works and one waits on you.
- An idle run doesn't pin it. If all open runs are idle, at the budget (`budget_reached`) or after an interrupt, the session can say `idle` with runs still open.
- A finished run usually brings no idle right away, because the agent takes a turn on the ending notice and the session stays `running` for it. A `requires_action` or `retries_exhausted` idle can come first, and an interrupt or the budget can hold the notice.

Use `workflow_run.status_ended`, not the session status, to learn that a run has ended.